Reporting is one of the functions of the Intuit Accountant Suite plugin for Claude. The marketplace listing says it can run reports like P&L (profit and loss), balance sheet, and A/R and A/P aging, where A/R is accounts receivable and A/P is accounts payable. The word "like" marks these as examples of the reports it offers.